**Removing the Slack link before closing a Claude account**

Order matters for a member on a Team or Enterprise plan who is closing their Claude account and wants the Slack account link and its tokens gone. Account deletion leaves the organization's Claude Tag data about them in place, including that link, their direct-message conversations, and notes. The step that removes the link and tokens is **Disconnect**, in the Claude app's **Home** tab in Slack, selected before the account is deleted.